**A company Python server and code running on Windows**

Diego, a quality analyst at a ceramics manufacturer, has Claude Science in Claude running code directly on Windows. His company hosts its own copy of Python packages, open to anyone on the office network without a password, and he would like Claude's installs to come from it.

That server is a package mirror, and his setup can use it. With Claude desktop app version 19.39161 or later, code you run directly on Windows can use a Python mirror that needs no login. Diego should check his app version first. The support covers Python mirrors without a login; conda packages don't work yet when code runs directly on Windows. He should also know the warning for this mode: malicious code could reach other websites.